# The HTTP layer of the Anthropic Python SDK

Every request that the Anthropic Python SDK makes to the Claude API is sent with `httpx2`, a fork of `httpx` that keeps the same API. Applications that need control over this layer, for example to use a proxy or a custom transport, supply their own client through the `http_client` argument.

That argument accepts only `httpx2` clients. The two packages have compatible APIs, but they are separate, and a client built from the `httpx` package makes the SDK raise a `TypeError`.

Among `httpx2` clients, the SDK's own classes are the recommended choice: `DefaultHttpxClient` for synchronous code and `DefaultAsyncHttpxClient` for asynchronous code. They retain the SDK's default configuration, including timeouts and connection limits. A raw `httpx2.Client` or `httpx2.AsyncClient` does not ensure that those defaults are kept.

The following client combines a custom base URL with a proxy:

```python
from anthropic import Anthropic, DefaultHttpxClient

client = Anthropic(
    base_url="http://my.test.server.example.com:8083",
    http_client=DefaultHttpxClient(
        proxy="http://my.test.proxy.example.com",
    ),
)
```

The two settings live in different places. `base_url` is an argument of `Anthropic`, and the environment variable `ANTHROPIC_BASE_URL` can supply it instead. `proxy` is an argument of `DefaultHttpxClient`.

`DefaultHttpxClient` also takes a `transport` argument. When `proxy` and `transport` are given together, the proxy wins: requests travel through it, and the transport goes unused.